During a cleanup, an IT administrator at an architecture practice finds an outside key entry in the firm's Claude API organization that was only made for a trial and is no longer wanted. Removing it is the job of Delete External Key, one of the Claude API External Keys endpoints, which deletes an external key config:

```
DELETE /v1/organizations/external_keys/{external_key_id}
```

She puts the config's ID in place of `{external_key_id}` and uses the **DELETE** method. One condition can block her: an External Key can't be deleted while the organization's Workspace Policy lists it as an allowed key. That case has the error code `external_key_in_workspace_policy` and HTTP status 400.